**A status panel that went quiet**

A travel planner runs an agent that calls a flight search tool, then a hotel tool, then a weather tool. Between those calls, the web page shows the model's short notes on what it is doing. The developer migrates the agent from Claude Sonnet 5.5 with thinking off to Claude Sonnet 5.6 on the Claude API. The trips still get planned, but the status panel stays blank.

Those notes are the model's progress updates between tool calls. On Claude Sonnet 5.6, they come back empty by default. No API error accompanies this, so error logs show nothing wrong.

The fix belongs in how the app reads responses: it can't assume that a progress update contains text. The developer handles this together with two related changes on Claude Sonnet 5.6, namely that responses can start with `thinking` blocks and that thinking counts toward `max_tokens`.